A new hire inherits an open-source project's helper bot on Claude Managed Agents and wants a known-good trace shape to compare with her own. Anthropic's example OpenTelemetry trace for a session, with both SDK and API tracing, provides one.

Its root is the application's `POST /chat` SERVER span, which holds four session event requests and one SDK tool span:

```text
POST /chat
  anthropic.sessions.events.stream
  anthropic.sessions.events.list
  anthropic.sessions.events.send          (user message)
  anthropic.custom_tool_use list_issues
  anthropic.sessions.events.send          (tool result)
```

Three `anthropic.session.turn` spans appear. The first follows the user message and ends with the stop reason `requires_action`, because the model asks for the custom tool `list_issues`. The second runs on another thread and is nested inside the first. The third starts with the tool result, under the last send request.